On Monday morning, a help desk technician at a radiology practice gets a dozen tickets with the same complaint: nobody can get into Claude Desktop, not even staff with valid work accounts. Each screen reads "Sign-in is blocked by this device’s configuration". New desktop settings went out over the weekend as part of preparing Cowork (local mode) for the Claude Enterprise HIPAA configuration.

That message points to `forceLoginOrgUUID`, the Claude Desktop policy key that restricts sign-in to one organization. If the deployed value is something Claude Desktop can't read as an organization ID, nobody can use the app on that computer. The fix is to have an Owner copy the organization ID from claude.ai admin settings, correct the value in the macOS configuration profile or Windows registry, and redeploy. Claude Desktop applies the key when it starts, so members quit and reopen the app.